A brand strategist worries that an automated helper will sound cold and undo years of work on the company's voice. He asks whether manner of speaking has ever been the deciding factor when a large company picked an AI model.

For Lyft it was. Lyft tested multiple models for its customer support assistant, and Anthropic's case study says the personality dimension proved decisive in the choice of Claude. Lyft needed an AI that felt like Lyft, which it defined as confident and capable but also warm and genuine. The team also knew what it wanted to avoid. Elyse Hovanesian, Lyft's Product Lead for AI in Support, called it "a dreadful chatbot that no one wants to interact with." Lyft's tests therefore covered brand tone and persona as well as the accuracy of responses.